**Our support leads read Claude's explanations for why a ticket went to a given team, and opinions differ on whether they're any good. How do we turn that into a number?**

Use an explainability score. In Claude-based ticket routing, it evaluates two things about the explanations Claude gives for its routing decisions: their quality and their relevance.

Human raters can do the scoring, and your support leads could fill that role. Have them rate each explanation on a scale, with 1–5 as one example, and then average the ratings. On a 1–5 scale, the goal is an average score of 4 or higher.